**I use yarn for everything and would rather not reach for npm. Can I still get the language server that Claude Code's typescript-lsp plugin calls for?**

You can. Yarn is the alternative to npm that the typescript-lsp plugin's README gives for installing the TypeScript language server globally:

```bash
yarn global add typescript-language-server typescript
```

This command names the same two packages, `typescript-language-server` and `typescript`, as the npm version, which is `npm install -g typescript-language-server typescript`. Either route is a global install. The typescript-lsp plugin itself is the TypeScript/JavaScript language server plugin for Claude Code in Anthropic's `claude-plugins-official` GitHub repository, with features like go-to-definition, find references, and error checking.